Before installing a briefing bot, a Slack workspace administrator asks her developer how it talks to Slack and GitHub, and what its tokens can reach. For the Daily brief quickstart in anthropics/claude-quickstarts, which runs on Claude Managed Agents, the two services use different routes and share one vault, the resource that holds credentials.

Slack is called with `curl`. The agent uses `conversations.history` to read channels and `chat.postMessage` to post. Its token is `$SLACK_BOT_TOKEN`, an environment variable that the vault substitutes, and it is limited to slack.com.

GitHub is read through the GitHub MCP server instead. The credential there is a `static_bearer` token from the same vault, and it is read-only. The administrator's answer is therefore one Slack token restricted to a single host and one GitHub token that cannot write.